To teach Claude a specialized workflow or a body of domain expertise in a form that can be used again, a user builds a reusable set of instructions, either by manual configuration or in natural conversation. That instruction set is a Skill. A Claude Enterprise organization that wants its teams to have such Skills deploys them across teams and manages them in its organizational skills catalog.